**Does it matter whether our BAA coverage depends on Legacy Zero Data Retention when we adopt Enterprise Frontier Safeguards?**

It determines where workloads with protected health information (PHI) run. It doesn't change where Enterprise Frontier Safeguards (EFS, in beta on Claude Platform) runs. With a Business Associate Agreement (BAA) and Legacy Zero Data Retention (ZDR), EFS goes in a new organization either way. Contact your Anthropic account team about that organization before you accept the terms.

For PHI workloads:

* **BAA coverage relies on Legacy ZDR:** use your Legacy ZDR workspace, in an organization without the no-PHI record, which is Anthropic's record that an organization doesn't process PHI.
* **BAA coverage doesn't rely on it:** use a separate organization with HIPAA readiness turned on.

The HIPAA Implementation Guide at https://trust.anthropic.com/resources helps you check what your BAA covers.